**I'm new here and want to test long-response continuation from my laptop, then hand it to the team running Microsoft Foundry. What do we each authenticate with?**

For your tests of Resumable Messages (beta) on the Claude API, sign in interactively with the CLI and let your requests take their access token from that sign-in. Other Claude API credentials are an option too.

Your Foundry colleagues use Foundry's own credentials, as on any cloud platform. They should learn their platform's rules for the feature before building, since some of those rules prevent a lost resumption token (the value that continues a paused turn) or a higher cost. Availability also varies: Amazon Bedrock excludes AWS GovCloud, and `bedrock-runtime` supports the feature through InvokeModel only, not Converse.